The create-cowork-plugin skill, from Anthropic's knowledge-work-plugins repository, comes with two reference files as additional resources for building Claude Cowork plugins:

```
references/component-schemas.md
references/example-plugins.md
```

The first holds detailed format specifications for every component type: skills, agents, hooks, MCP, legacy commands and CONNECTORS.md. The second contains three complete example plugin structures at different complexity levels.